**When does prompt caching on the Claude API actually pay off? I can't tell whether my app qualifies.**

Check whether your requests repeat the same context. Prompt caching is a Claude API feature that reduces cost when identical context is sent across multiple requests. A typical case is a large document, around 50KB of text, placed in the `system` prompt while the user message changes from call to call. An app that asks twenty different questions about one long report fits that pattern.

The saving begins with the second request, because the first is billed at full cost, and it covers only the cached portion. In the TypeScript SDK (`@anthropic-ai/sdk`), the simplest way to enable it is passing `cache_control: { type: "ephemeral" }` to `client.messages.create`.